A press goes down mid-shift, and the maintenance planner runs the breakdown workflow in the Claude for Manufacturing plugin. The results come back in the conversation, but the Operations dashboard has not changed. That is by design. The Operations command-center page carries the morning numbers, the downtime log, exceptions and the maintenance picture. It is fed by two chains (the plugin's numbered workflows): Chain 3 nightly and Chain 4 on a breakdown. Only Chain 3 publishes the live dashboard. Chain 4 offers the page in the conversation for the user to place, and so does the `daily-production-report` skill when run alone. The plugin's stated reason is that "two pages showing the same numbers is how a meeting ends up arguing about which is right."